Getting from a loose idea to something a product owner can pick up starts with an informal description of the problem given to Claude. A brainstorm follows, in which Claude plays analyst and probes scope, users, constraints and the definition of success. Claude then drafts a proto-spec from the organization's template, the originator fixes whatever Claude got wrong, and the file is committed to a shared, version-controlled home. Those five steps make up the `intent.md` play in the Plan stage of Anthropic's AI-native SDLC playbook.